A CPA handling many small clients in January wants each handoff to say plainly what is still left to do. For clients who use the tax-prep skill in Anthropic's small-business plugin, the deliverable ends with a next-steps checklist written for the accountant. It covers four things: missing W-9s to collect, assumptions to verify, open book items that could move the number, and the deadlines to hit. These draw on the earlier work. The 1099-NEC candidate list carries W-9 status and a missing-W-9 action list, the quarterly estimate carries a due date and an assumptions table, and the `month-end-prep` step reports anything still unresolved in the books. In the default output, an HTML cover page for the packet, the accountant checklist appears as rows.